A developer at a recipe-planning startup is cleaning up an experiment in which the team used its own encryption key for data stored by Claude. She sees two places to remove things, her company's key vault and the Claude Console, and assumes either one does the same job.

They differ. With customer-managed encryption keys (CMEK) on Claude Platform, the key lives in the customer's own key management service (KMS), and Claude keeps a record that points to it. Deleting the key in the KMS leaves Anthropic unable to recover the data that key protects, since Anthropic keeps no copy. Deleting the record, with **Delete encryption key** in the Claude Console, is a separate action that works only while no workspace, archived ones included, uses the key. She should decide which of the two she means before removing anything.